**Q: My teammate's Claude Code says "Connection closed mid-response" and mine says "Connection lost mid-response". Are we hitting different bugs?**

You are seeing the same message in two wordings, and your teammate's is the older one. Before Claude Code v2.1.227, `Connection lost mid-response` read `Connection closed mid-response`. It means the connection dropped while a response was streaming, or a proxy or gateway ended the response body before the response finished. A second message was worded differently too: `The response stopped arriving` read `Response stalled mid-stream` before v2.1.227. That one means the connection stayed open but stopped delivering data, so the streaming idle watchdog aborted it.